Claude Code's message "Your organization has disabled API key authentication" (v2.1.169 or later) ends with a recovery hint after the `·`. The hint varies by where the rejected key came from, and it takes one of five forms:

```text
Run /login to sign in with your claude.ai account
Unset ANTHROPIC_API_KEY to use your claude.ai account instead
Unset ANTHROPIC_API_KEY and run /login to sign in with your claude.ai account
Unset the apiKeyHelper setting and run /login to sign in with your claude.ai account
Sign in again with your claude.ai account
```

`ANTHROPIC_API_KEY` is an environment variable, and `apiKeyHelper` is a setting in `settings.json`.